**Q: I have VS Code connected to the Sentry MCP server. What happens internally when I add the filesystem server too?**

Visual Studio Code creates a second client. In the Model Context Protocol (MCP), Visual Studio Code acts as an MCP host, the AI application that manages MCP clients. When it established the connection to the Sentry MCP server, its runtime instantiated an MCP client object that maintains that connection.

When Visual Studio Code subsequently connects to another MCP server, such as the local filesystem server, the runtime instantiates an additional MCP client object to maintain the new connection. You end up with two client objects inside one host, one dedicated to Sentry and one dedicated to the filesystem server.